**When something is missing: fallbacks in Claude for Manufacturing**

Sessions differ in which tools they offer, and the shared reply rules of the Claude for Manufacturing plugin spell out what a skill does when a writer, a template or write access is absent.

**No Word or Excel skill in the session.** The first choice for saved copies is the session's own Word or Excel skill; Cowork provides both. Failing that, a skill turns to `python-docx` or `openpyxl`, but only where already installed. Installing a package for the purpose is forbidden, and so is assembling the file's XML by hand, since the rules hold that a file Word cannot open is worse than no file.

**No writer at all.** The skill writes nothing and says so in one line: *"No Word copy this session: no Word writer available."* The document is already in the reply. Falling back to `.txt` or `.md` is not an option for a document, because a plain-text quote reads as an unfinished draft, and plain text is the result a person gets when nobody names a format.

**No Word template from the plant.** A controlled document, such as a customer quote or an NCR (nonconformance report), keeps the structure captured by the `onboarding` skill. When the captured example is a `.docx` in the documents folder, the Word copy is started from that file. When it is not, the skill uses a plain layout and leaves in place the *template not on file* flag that the document already carries.

**No write access for a record.** A record is a handoff to another skill or a store, for example a downtime record. If it cannot be saved this session, it is printed whole as a table, never as a code block, and labelled *not stored — paste this back next time*.